**I've rewritten my deck prompt for Claude Cowork four times and the result still feels thin. What wording am I missing?**

The wording probably isn't the bottleneck. When Claude Cowork builds a deck from your tools, what comes back is mostly determined by what you let it read. Connecting one more source usually improves the deck more than another rewrite of the prompt does.

Put your setup time into access instead. For a quarterly board deck, that means the channels where the quarter was discussed, the folder holding the finance report, and the dashboards you want checked. Slack and Google Drive connect through connectors, local files are opened up in Claude Desktop, and live dashboards are read through Claude in Chrome.